BixBench is a science benchmark, or standard test for AI models, that measures data analysis. The model has to run over 50 real biology data analyses and then answer nearly 300 questions about the results. It appears among the four science benchmarks described in the Claude Academy course AI Fluency for Scientists (beta).